An empty `thinking` field is a case that every app using Claude API thinking blocks has to handle. The field holds the summary when `display` is `"summarized"`, but the summary can be absent even from a response that finished normally. Such a block isn't useless. If it has a `signature`, the field containing the full thinking in encrypted form, it goes back to the API under the usual rules, as part of the unchanged assistant `content`.